Output quality in Claude's OpenAI SDK compatibility layer depends on the prompt as well as on the request fields. The layer lets a developer evaluate Claude with a few code changes to an OpenAI SDK client, which makes it easy to reuse an existing prompt untouched. A prompt that has been adjusted extensively, however, is likely tuned to OpenAI specifically. Anthropic suggests reworking it for Claude with the help of its Prompting best practices guide.